**Q: I'm building a typed client and need to parse the result. What does the API send back after I add a service account to a workspace?**

The Claude API's Create Service Account Workspace Member endpoint (`POST /v1/organizations/workspaces/{workspace_id}/service_accounts`) returns a `ServiceAccountWorkspaceMember` object. An example 200 response, with placeholder IDs, looks like this:

```json
{
  "created_by_actor_id": "created_by_actor_id",
  "implicit": true,
  "service_account_id": "service_account_id",
  "type": "service_account_workspace_member",
  "workspace_id": "workspace_id",
  "workspace_role": "workspace_admin"
}
```

In this example, `implicit` is a boolean and the other five fields are strings. The `type` field has the value `"service_account_workspace_member"`. The `service_account_id`, `workspace_id` and `workspace_role` fields share their names with the request's body and path parameters, and `created_by_actor_id` completes the object.